A meeting-notes assistant treats any HTTP 200 from the Claude API as success. One day its history-shrinking job deletes old messages, reads the first content item to get the summary, and crashes because the list is empty.

The job uses on-demand compaction (beta `compact-2026-09-04`), where `"compaction": {"type": "summarize"}` asks the server to summarize earlier messages into a signed `compaction` block. When no summary could be written, the response is still a 200. Its `content` is empty, it has no block, and `stop_reason` is the one from the summarization call itself, such as `max_tokens` or `refusal`.

The status code alone cannot tell the two outcomes apart. The assistant should confirm that the block is present, with `stop_reason: "compaction"`, before dropping any messages. If the block is missing, the full history stays in place and `stop_reason` explains what happened.